**Q: Claude Enterprise: one KMS key per department, doable?**

No. Customer-managed encryption keys (CMEK) on Claude Enterprise work at the level of the organization, and an organization can add just one key. That single AWS KMS key applies to everyone, so there's no way to give each department in the organization its own.

The choice is also final. After the key is added, you can't remove it from the organization or replace it with another, and should it be deleted, Anthropic can't recover the data under its protection.

Attaching a key to an individual workspace is how Claude Platform handles CMEK, and that step is equally irreversible.